The Binder Gauntlet back-tests page offers two routes for reproducing its developability comparison. Users whose designs are small proteins can keep the page's existing reference panel of public small proteins. Others pick reference proteins that match their own modality and size and have public sequences; the page points to INN records in ChEMBL and to deposited structures that include the binding partner, where such structures exist.